**Extracting named values from claims is not yet available (Claude API federation rules)**

Pulling named values out of a JWT's claims with CEL expressions is something a Claude API federation rule cannot do yet. A field is reserved for the purpose, a map from each name to its expression, but filling it with anything makes rule creation fail with a 400 error. Responses always report it as null. When building a request body, omit this optional field or leave it empty; its name is `attributes`.